# Handover note: our Claude Haiku 5.5 rollout across platforms

You are inheriting a service that calls Claude Haiku 4.5 through the Messages API on several platforms and stores conversations, including their thinking blocks, for later replay. Here is what to know before switching it to Claude Haiku 5.5.

**Most IDs collapse into one.** We currently hold `claude-haiku-4-5-20251001` for Claude Models on Google Cloud (Anthropic managed), `claude-haiku-4-5@20251001` for the Google managed variant, and `claude-haiku-4-5` for Microsoft Foundry and Claude Platform on AWS. All four entries become `claude-haiku-5-5`.

**Do not wait for a dated ID.** On the Claude API, Claude Haiku 4.5 answered to both `claude-haiku-4-5-20251001` and `claude-haiku-4-5`. Claude Haiku 5.5 has only `claude-haiku-5-5`, a fixed ID with neither a date suffix nor a separate alias.

**Amazon Bedrock keeps its own spelling.** Our traffic there uses the `bedrock-mantle` endpoint, where `anthropic.claude-haiku-4-5` changes to `anthropic.claude-haiku-5-5`. Check AWS's model card for Claude Haiku 5.5 to see which regions each Amazon Bedrock endpoint covers.

**Shared IDs do not make accounts interchangeable.** Our replay job sends stored conversations through whichever account is free. On Claude Haiku 5.5, each conversation should go back through the account that produced it. Because we return thinking blocks, the history also has to be append-only: `system`, `tools` and earlier `messages` stay as they were from one request to the next.

**Capacity is an open item.** Our organization has a Priority Tier commitment on Claude Haiku 4.5. Priority Tier is not supported on Claude Haiku 5.5, so the new traffic needs its own capacity plan.